**`token_type` and its neighbors in a Managed Agents token response**

`token_type` is set to `"Bearer"` in the documented JSON that an authorization server returns after accepting a Claude Managed Agents workload authorization grant, the beta JWT identifying an agent. Three other fields accompany it: `access_token`, `expires_in` and `scope`.

```json
{
  "access_token": "eyJhbGciOiJSUzI1NiIs...",
  "token_type": "Bearer",
  "expires_in": 300,
  "scope": "tickets:read"
}
```

The values 300 and `"tickets:read"` belong to this example.